Gloria manages a sales office and has just heard that her company will run Claude in Office through Amazon Bedrock, without individual logins to Claude. She relies on it to fix forecast formulas, rework slides and sort a crowded inbox, and fears losing that.

Her daily work carries over. In the Claude Office add-ins, these features work both with a Claude account and through a third-party platform (Bedrock, Vertex AI, Microsoft Foundry or an LLM gateway):

- chatting with a spreadsheet, deck, document or email
- reading and editing cells, slides, formulas and document text
- reading, searching and triaging the mailbox and calendar in Outlook

On third-party paths, Outlook needs Microsoft Graph admin consent and Claude Opus 4.7 or later, or Claude Sonnet 5 or later, available on the connection path.